Who recorded an attestation (a person's statement about a security control), and when? A Security posture activity from the Compliance API Activity Feed answers both questions when its `action` is `attested` and its actor type is `user_actor`. The moment the person attested is the `created_at` timestamp. Their `email_address` and `user_id`, shown alongside an `ip_address` and a `user_agent`, sit inside the `actor` object.